The Claude Team plan for scientists, Anthropic's discounted plan for verified research groups at academic and nonprofit institutions, accepts 1–25 seats per group. Groups that need more than that are asked to contact Anthropic. Besides monthly pricing, the plan offers annual billing, which under promotional pricing comes to $0 per Standard seat or $180 per Premium seat.